**Declaring tool parameters by hand in C#**

To declare which arguments a tool accepts in the Claude C# SDK's beta tool runner (the helper that automates the tool-calling loop), spell out each parameter yourself. Serialize an anonymous object such as `new { type = "number" }` into a `JsonElement`, store it in a dictionary under the parameter's name, and list the mandatory names separately. Those pieces fill the `Properties` and `Required` members of an `InputSchema`, which goes on the tool's `BetaTool` definition.

```csharp
var definition = new BetaTool
{
    Name = "calculate_sum",
    Description = "Add two numbers together.",
    InputSchema = new InputSchema
    {
        Properties = new Dictionary<string, JsonElement>
        {
            ["a"] = JsonSerializer.SerializeToElement(new { type = "number" }),
            ["b"] = JsonSerializer.SerializeToElement(new { type = "number" }),
        },
        Required = ["a", "b"],
    },
};
```